Changes to a seller's accounts are sorted into three parts under a heading of the form "Watchlist — [window]". The "Act on these" table shows the account or contact, what changed, when, why it matters and the next step. Job changes go in "Champion moves", with columns for contact, from, to, new title, role started, fit and next step. Accounts with smaller changes get one line each under "Also changed". This layout is the output template of the watchlist skill in the Common Room plugin.